"We value collaboration — how collaborative are you?" is a leading question, since it tells the candidate what the company hopes to hear, and Anthropic's small-business plugin uses it as an example of what to avoid in an interview. A companion rule is to ask a single question at a time and not to bundle two together. Both points are among the question writing tips in the interview guide reference of the plugin's job-post-builder skill.